An interior-design marketplace is adding error handling to the client that reads Anthropic's tamper-evident access record. The developer planned a separate failure parser for each response type and a single retry loop.

One parser is enough for the Access Transparency transparency log (beta). All six endpoints, including the text and binary ones, report errors in the standard Compliance API JSON error envelope. The handling differs by status:

- `400` covers an unknown query parameter or an invalid value for one of the endpoint's own parameters. It also appears when the key covers a whole parent organization and the Compliance API is enabled for your organization but not for that parent.
- `429` means rate limited. The limit is the Compliance API's, shared and applied for each parent organization. Honor `retry-after`.
- `503` means the log is temporarily unavailable. Retry with backoff.